How many tool calls and tokens a model spends on a Claude Code prompt depends on how much work it has been told to put in. A developer can ask for the leanest path to the goal, with minimal calls, minimal tokens and little extra work, or can give the model permission to use whatever resources the job requires. The control that sends this signal is the effort level, with the lowest setting at the lean end and max at the other.